An experimental feature or new model capability on Claude Platform can be reached ahead of its arrival in the standard API. The mechanism for that early access is the beta header. Thinking between tool calls on Claude Opus 4.5 and Claude Haiku 4.5 shows the pattern: in the Messages API, these models need extended thinking (deprecated) and the header `interleaved-thinking-2025-05-14`.